Code that needs to recognize an approval refusal on Claude Platform has three strings to match. In a workspace where Enterprise Frontier Safeguards (EFS) is turned on, Anthropic can reject a request with status 400 and label it `access_transparency_not_approved`, `human_review_exemption_not_approved`, or `storage_not_approved`. The place to read that label in the error response is `error.details.error_code`.